**Q: Provisioning script, empty channel, `thread` mode in the same call that sets it up. Doesn't the setup itself count as Claude being used there?**

It doesn't. The Claude Tag API (beta, Claude Enterprise organizations only) never offers the `thread` reply mode in a Slack channel in which Claude hasn't been used, and that includes a channel that your own request is setting up. `thread` is the mode that starts a session in a thread under each new top-level message from a workspace member.

The request returns `400`, and because it also set the channel up, its `error_code` is `slack_channel_set_up_settings_refused`. Leave `thread` out of the setup and try it with Update Slack Channel once Claude has been used there. It can still be refused if your organization doesn't have `thread`, or in a code or shared channel.